**Sign-in lives at `https://login.example.com`, tokens at `https://tokens.example.com/token`. Saving the second one in my MCP tunnel's OAuth settings fails. Typo or rule?**

It's a rule. In a Tunnel OAuth configuration for a Claude Enterprise MCP tunnel, the **Token endpoint** field accepts two kinds of URL only: one under `tunnel.anthropic.com`, or one on the origin of **Authorization endpoint**. Your token URL is neither, since its host differs from `login.example.com`, so claude.ai rejects it.

A URL on the authorization endpoint's origin passes the check. For a URL under `tunnel.anthropic.com`, route the authorization server through the tunnel, then have an Owner enter that route's tunnel hostname in **Token endpoint**. Members have to connect again after that change.